Results from `GET /v1/organizations/plugins` (Plugins API, Claude Enterprise organizations) span the organization's marketplaces and members' personal marketplaces, sorted by `created_at` in descending order. The available filters are:

- `owner_type`: `organization` or `user`
- `owner_user_id`: an ID prefixed `user_`
- `marketplace_id`
- `created_at[gte]`, `created_at[gt]`, `created_at[lte]`, `created_at[lt]`: RFC 3339 timestamps

When several are sent together, they combine with AND, so a plugin is returned only if it satisfies each of them.